"Is X in the library?" and "get me ads from X" can produce the same empty search result, yet they call for different replies. Someone who is only checking should be told the brand is absent, with an add mentioned as one possibility and no pressure, since they may not want the data at all. Someone who needs the ads is stuck without the brand, so the next step is to confirm and add it. Both paths require confirmation before anything is added. This split is how the QuickDesign skill tells Claude to handle misses in Spy Brands.